Vibe.co, a self-serve streaming TV advertising platform, gives new users a two-step route to using it with Claude. They first create a free account at vibe.co. They then connect that account to Claude from the Vibe.co listing on the Claude marketplace, which is found at claude.com/marketplace/plugins/vibe-co and has an "Add to Claude" button.